**Is formula injection from a contract a realistic worry with diligence-grid, and which output file is most at risk?**

The `diligence-grid` README in anthropics/claude-for-legal treats it as realistic. It says counterparty-uploaded contracts routinely contain strings that Excel and Google Sheets will execute as formulas the moment the deal team opens the file, unless the cells are neutralized. Its examples are `=HYPERLINK(...)` used for exfiltration and `=cmd|...` DDE on older Excel. The sources CSV, `./out/diligence-grid-<date>_sources.csv`, is the larger exposure, because verbatim quotes are the attacker-controlled surface. The template's `grid-writer` worker counters this by prefixing an apostrophe to cells that begin with characters such as `=`.